**Do brand images count, and why is there no log of the refusal?**

Marisol, a marketing coordinator, wanted a skill with logo files and a long PDF brand guide. Her first upload to Claude Desktop on third-party (3P) was refused, so she started shrinking images. Her administrator, meanwhile, found no trace of the attempt in the OpenTelemetry collector.

Shrinking was wasted effort. Skill scanning, the security check on skills and plugins that users add, enforces size and file type limits, but those limits don't apply to files that a scan skips, such as PNG and JPEG images and PDFs. Something else in the upload caused the refusal.

The app tells the user why it refused a skill or plugin, so Marisol should read that message. Her administrator's empty search is expected: Claude Desktop sends no scan record for such a refusal.